Each row in a textile-sourcing platform's internal access report needs a client name, and the developer has been guessing from timestamps. The platform offers Enterprise Frontier Safeguards (EFS) to apparel brands.

The rows are Access Transparency records. They arrive in the platform's own Compliance API Activity Feed and don't go directly to the brands. Attribution follows a fixed order that needs no guessing:

1. Read the record's `user_profile_id`, which identifies the customer.
2. If that field is absent, read `resource_details.id`, which is the message ID, and match it against the platform's log of message IDs.
3. If the record has neither field, it doesn't name a customer.

The report therefore needs a way to show a row with no brand attached.